**Overloaded EU model: can a scheduled task jump to another region?**

*Scheduled task on `eu.anthropic.claude-opus-5`, Claude Desktop on third-party (3P). The provider says overloaded. Where does it go?*

Only to another `eu.anthropic.` model in your `inferenceModels` list. For an overload, Claude Desktop on 3P (20.10192.0 or later) accepts just those IDs whose region or route parts, the pieces around the model's name, match the original ID. There is one exception: work that was running on a `global.anthropic.` model may continue on any ID you list. Overload switching covers scheduled task runs, project chats, and the other chats and tasks of a project that has a project chat. Other chats, tasks, and Code sessions keep their model. The rules are looser when a model is removed from the list.